A novelist using Chloe's story-planning app has spent an hour developing a plot with the agent. She wants to explore a darker ending but is afraid of spoiling the thread she likes. Chloe considered duplicating the conversation file by hand.

`fork_session()` in the Claude Agent SDK for Python, available from `claude-agent-sdk` v0.1.51, is the primitive for "try a different approach" features like this. It copies the session's transcript into a new file and remaps the message IDs to fresh values. The original is left untouched, so the user keeps the first thread and gains a second one for experiments.

```python
from claude_agent_sdk import fork_session

def try_different_approach(session_id: str, project_dir: str) -> str:
    fork = fork_session(session_id, directory=project_dir, title="Darker ending")
    return fork.session_id
```

The fork starts with the same message history as the session it was copied from.